`lifecycle { create_before_destroy = true }` makes Terraform create a new service account and update the federation rule that targets it before archiving the old account. It matters because the Anthropic Terraform provider replaces a service account when you rename it. For an account that a federation rule targets:

1. Add the lifecycle setting to the service account.
2. Turn off deletion protection and apply only that change.
3. Edit the name, then apply.
4. Restore `deletion_protection = true` and apply.